**Separating the author from the tester of a Skill**

A developer who wants both help drafting an Agent Skill and a real check of the draft can get each from a different Claude instance. One conversation serves for designing and refining the `SKILL.md` instructions. A fresh instance, given the Skill, then attempts real tasks and shows how the instructions hold up. Claude models suit this arrangement, since they can identify the information agents need and also write agent instructions that work. Anthropic labels the designing instance "Claude A" and the testing instance "Claude B", and describes this as the most effective development process.